A freelance web developer on macOS splits her day between iTerm2 and VS Code's integrated terminal. In both, Option+Enter fails to add a newline in the Claude Code CLI and Option+P fails to switch models.

Most macOS terminals do not send Option as a modifier by default, so Claude Code's Option-key shortcuts do nothing until each terminal is told to send it. She needs one change per application.

In iTerm2, she opens Settings → Profiles → Keys → General and sets both Left Option key and Right Option key to "Esc+".

In VS Code, she adds this entry to her settings:

```json
"terminal.integrated.macOptionIsMeta": true
```

The word Meta in that name is the historical Unix term for the key now labeled Option or Alt. With both changes made, the shortcuts reach Claude Code in either window.